Fatima manages the marketing department at a consumer goods company. Several people have moved between teams this quarter, and she asks her admin, Jonas, for a current roster of who is in marketing's group in Claude Enterprise.

Jonas can pull it from the Claude API's beta organization endpoints for RBAC Groups. The members path under a group's ID lists that group's members:

```
GET /v1/organizations/rbac_groups/{rbac_group_id}/members
```

He replaces `{rbac_group_id}` with the marketing group's ID. If he doesn't have that ID yet, `GET /v1/organizations/rbac_groups` lists the RBAC Groups in the Claude Enterprise tenant. The same members path also accepts a POST, but that method adds a User, so for Fatima's roster Jonas uses GET.